A staffing agency wants a checklist of recruiter channels in Slack that still lack Claude, so that managers can chase the stragglers. The developer's first draft pulls channels from List Slack Channels and searches the result for unconfigured ones, and the checklist comes out empty.

List Slack Channels belongs to the Claude Tag API, which is in beta for Claude Enterprise organizations only. Its lists contain just the channels that are set up, meaning those for which Claude Tag holds a settings record. The stragglers are exactly the channels that never appear. Slack, not this API, holds a workspace's full channel list.

The checklist needs both systems. Take the complete list from Slack, call List Slack Channels with the required `slack_workspace_id`, and compare on `channel_id` under each object's `slack` field. One caution applies: a channel shared with a whole Enterprise Grid might be stored under the Grid's ID.